**Case study: moving a flagged-message script to a shared build machine on Claude Platform**

A script that reads flagged messages through the Safety Cases API works on an analyst's laptop. Before it moves to a shared build machine, predict what each difference between the machines could cause. Each such request is called a message read.

*The build machine sets `ANTHROPIC_API_KEY` to a Developer API key.* On Claude Platform, message reads sent with a Developer API key return 404. The script must send an access token for flagged messages. Clear any variable that holds a different credential:

```bash
unset ANTHROPIC_API_KEY
unset ANTHROPIC_AUTH_TOKEN
```

*The script will run under a service account.* A 403 is the symptom to expect if the token lacks the `flagged_messages:read` scope or if the service account lacks the admin role. The same role requirement applies when the token belongs to a user.

*The build machine has a different network address.* This matters if the organization has an IP allowlist. In that case a 403 calls for sending the read from an address on the list.

*A token copied earlier sits in `ANTHROPIC_AUTH_TOKEN`.* A 401 on a message read says that the credential is invalid, expired, or revoked. Obtain a new access token for flagged messages, and unset the variable if it still contains the old token.

*The script lists Safety Cases before it reads any message.* That request has its own diagnosis. Should it fail with 401, 403, or 404, walk through the Safety Cases API's "Get access" instructions and compare the setup with every step.